**Q: Long Claude Tag thread, passing it to a teammate. Quickest way to catch them up?**

Ask Claude for a handoff summary inside the Slack thread itself. For a teammate named Marta, the message would be:

```text
@Claude summarize this thread for Marta: what's been tried, what's decided, and what's still open.
```

Marta gets the state of the work in one message, and the full history sits above it if she wants the detail. She needs a way into the thread, so invite her to the channel, or share the thread link if the channel is public. Anyone in the channel can steer the session by replying, so she can carry on from the summary without re-mentioning @Claude.